**Q: I'm trimming our Claude Code self-hosted alert rules. If the orchestrator disconnects, sessions pile up and `ClaudeOrchestratorSessionsWaiting` catches it, so `ClaudeOrchestratorDisconnected` is redundant, right?**

It isn't, so keep both loaded. `ClaudeOrchestratorSessionsWaiting` stops firing about 2 minutes after the last orchestrator in the namespace disconnects. The sample rule `ClaudeOrchestratorDisconnected` covers an orchestrator that cannot reach the Anthropic control plane:

```yaml
- alert: ClaudeOrchestratorDisconnected
  expr: claude_code_self_hosted_orchestrator_connected == 0
  for: 2m
  labels: {severity: critical}
```

This pairing is for environments with on-demand runners, where the orchestrator is the process that starts runners as Claude Code cloud sessions queue. Self-hosted environments are in public beta on Team and Enterprise plans.